In Step 5, the customer-inquiry-intake skill of Anthropic's Claude for Manufacturing plugin drafts the questions back to the customer about an RFQ as one clear list, written as an email the estimator can send. The questions follow the order a person would ask them, and they carry enough context that the customer can reply without opening the file again. A bulleted list of field names is not the format the skill asks for.